**Can I get GitHub Actions federated with Claude purely by editing workflow YAML?**

YAML covers only half of it. Workload Identity Federation (WIF) needs configuration in both GitHub and Anthropic.

In GitHub, the workflow grants the `id-token: write` permission, fetches its OIDC token (the signed JWT that GitHub issues for the run), and writes that token to a file such as `/tmp/gha-jwt`.

In Anthropic, you set up three resources. You register a federation issuer for `https://token.actions.githubusercontent.com`, create a service account, and create a federation rule that matches the token's claims and targets that service account. The **Connect workload** wizard on the Claude Console's Workload identity page walks you through all three. With both sides in place, the workflow exchanges GitHub's token for a short-lived Anthropic access token and calls the Claude API.